Correcting an account's title or updating who is named as beneficiary remains a job for the advisor's normal custodian/CRM workflow, even when an estate brief has exposed the problem. Claude is told to make neither change. Advisor-approved CRM follow-up tasks are the sole thing it writes to an outside system when running the estate-and-tax-brief skill, a component of Claude for Financial Advisors, the plugin from Anthropic.